**`truncated: true` on an answer that looks complete**

*I always read `truncated` as "text was cut off." But a Compliance API local session transcript flags a web-search-based answer from Claude that seems whole. Why?*

The flag covers more than shortened text. Local session transcripts, available to Claude Enterprise organizations, leave out citation metadata on `text` blocks, such as the source citations attached to an answer built on web search results. The text itself is returned, and the block is marked with `truncated` set to `true` because its citations were omitted.

An answer that originally carried citations will therefore show the flag even when none of its wording was cut. If your export tool labels every flagged block as shortened, relabel it to allow for omitted metadata, and don't expect citation data from this endpoint.